The maintainers of an open-source project run an agent on the Claude API that labels new bug reports each night. They also score it against a test set after each prompt change, and they want to label three years of old issues. Prompt caching, which reuses repeated context, is already on, and they ask which saving comes next without hurting quality.

For unattended agent work, batching through the Batch API is the second-largest free cost lever after prompt caching. "Free" means that it cuts spend without touching quality: tokens cost 50% less, and results arrive within 24 hours.

All three jobs are typical fits. The recurring triage run is a scheduled job, the scoring is an evaluation run, and labeling the old issues is a backfill. The maintainers can submit each through the Batch API.